**Q: As a Workspace admin, I'd like to give Claude to a few groups instead of the whole company. My understanding is that's possible?**

Yes. A Google Workspace admin can deploy Claude for Google Workspace from the Google Admin console either to the whole domain or to selected groups, so a rollout to only a few groups is supported. Admin deployment is one of two installation routes for this beta add-on. The other is installing it from the Google Workspace Marketplace. Workspace admins can also control who installs it.